Customers of a home-renovation estimating app can open a "how we got this number" view. The agent behind it runs on Claude Managed Agents and has an advisor, a model the session can consult mid-turn, enabled with `advisor: {type: "enabled", model}` inside `multiagent`. The developer's first sketch assumes that every exchange with the advisor will yield readable text to display.

Two properties of the advisor feature should shape that design. Advisor use involves consultation threads, so the view needs a way to account for them alongside the agent's main work. Delivery from the advisor also takes one of two forms, plaintext or redacted. A screen built only for plaintext covers one of those cases, so the developer should plan a second display state for a redacted delivery before shipping the view.